The **Link account** form at https://portal.anthropic.com/linked-accounts asks you to select a cloud and enter the account's ID. AWS takes the 12-digit account ID. Microsoft Azure takes a pair of values, the subscription ID and the directory (tenant) ID. Google Cloud takes the project ID, and the project number is the wrong value to enter. The form belongs to Anthropic's Verification Portal.